Dana, a paralegal, wants to know where the label at the top of a contract review memo comes from, and whether a colleague in a different role would see the same one.

In the commercial-legal plugin of Anthropic's claude-for-legal repository, the vendor-agreement-review skill assembles its memo in Step 6. There it tells Claude to prepend the work-product header taken from the `## Outputs` section of the plugin's configuration file:

```
~/.claude/plugins/config/claude-for-legal/commercial-legal/CLAUDE.md
```

The header is not the same for everyone. It differs by user role, which the same file records under `## Who's using this`. The memo template itself holds only a placeholder on its first line:

```markdown
[WORK-PRODUCT HEADER — per plugin config ## Outputs]
```

To see which header applies to her, Dana can read those two sections of the file.